A team that wants to ask @Claude in a channel to turn a discussion into an Asana task, or to report where an Asana project stands, needs Asana connected to Claude Tag. Task filing and project status lookups come from Claude Tag's Asana connector. They are available only in channels where that connector is switched on, and in every such channel Claude can do both.